An Azure workload that calls the Claude API with its managed identity needs three things on the Anthropic side: a registered Microsoft Entra issuer, a service account, and a federation rule that matches the claims in the Entra token. These Workload Identity Federation resources can be created by sending their values to the Admin API, or by following a Claude Console wizard. To reach the wizard, go to `platform.claude.com/keys/workload-identity` (the Workload identity page), click **Connect workload**, and pick the tile labeled **Microsoft Entra**.